To bring an Enterprise Grid workspace into the Claude Tag API's lists when it currently answers `404`, set up one of its channels. This applies to a Slack workspace that your organization owns solely through its Grid connection and that has no Claude Tag settings record yet. Setting up the channel also sets up the workspace, with no settings on it. The request that does both is Set Up Slack Channel. The API is in beta and is available to Claude Enterprise organizations only.